Local session capture in the Claude Enterprise Compliance API happens on the server side: Anthropic records each conversation as its requests reach the Claude API. No software is installed on the device, and collection is limited to requests the client already sends. A transcript therefore shows what Claude was asked to do and what it returned, not what occurred on the machine. File and network activity is visible solely through tool calls and tool results, so local files the session never sent are absent.